**Porting a by-value tool addition to Vertex**

Code that puts a whole tool definition inside a `tool_addition` block will not carry over unchanged to Vertex or Bedrock Mantle. Supplying a definition by value in the mid-conversation tool changes beta, which adds and removes Claude's tools between turns, depends on the header `inline-tools-2026-09-15`, a header that also accepts references. Those two platforms lack it. There, the tool has to be declared in `tools[]` in advance and added by name, because their sole header is the reference-only `mid-conversation-tool-changes-2026-07-01`. Neither header brings the feature to Claude Sonnet 5.